**Our Claude API app feels slow. Where do I even start looking?**

There are three places to look, and it makes sense to go cheapest first. Start with your application's own timing logs, which cost nothing to read. Next, read the code that builds requests and runs the agent loop; that is also unbilled. The third option is a timed baseline run, where you send your current setup through real tasks and clock it. Because that run makes real Claude API calls, it is billed, so estimate the cost and get the spend approved first. Once you have evidence, name the part of the wait that is largest and say what supports that conclusion.